**Keeping session transcripts in a key-value store**

Two structures hold Claude Agent SDK sessions in the SDK's key-value design: a list for each transcript and a sorted index of sessions. New entries reach a transcript's list when `append()` pushes them, and a range read in `load()` brings them back. The reference `SessionStore` adapter that implements this design uses Redis as its example backend. It is code to copy rather than install, named `redis_session_store.py` in the Python SDK repository and located under `examples/session-stores/redis` in the TypeScript one.